An add-in that connects successfully and then fails on every message is the result of deploying Claude's Outlook add-in on a third-party platform where only older models are enabled. The supported models there are limited to Claude Opus 4.7 and later and Claude Sonnet 5 and later. The `claude-for-msft-365-install` setup wizard asks admins whether they want Excel/Word/PowerPoint, Outlook, or both, because the mail app uses a separate manifest and brings additional prerequisites. This model requirement is one of those prerequisites for Claude for Outlook.